**Q: Deploying a Go worker in a container. What does it need at runtime to authenticate to the Claude API with a key?**

Set the `ANTHROPIC_API_KEY` environment variable in the container, and the Anthropic Go SDK picks it up by default:

```go
client := anthropic.NewClient()
```

When the key reaches your program some other way, pass it explicitly with an option from `github.com/anthropics/anthropic-sdk-go/v2/option`:

```go
client := anthropic.NewClient(option.WithAPIKey("my-anthropic-api-key"))
```

Check what kind of key you were issued before shipping. A personal or service account key that is scoped to the organization needs one more piece of information: requests must carry the workspace ID in the `anthropic-workspace-id` header.